**A colleague told me the Messages API behaves identically for images on Amazon Bedrock and on the Claude API. Can I trust that?**

Only partly. Model coverage matches: on Amazon Bedrock, every Claude model accepts images through the Messages API. The rules for delivering those images are tighter, in three ways. First, the image must be embedded in the request as base64 data, so the `url` source and the Files API `file_id` source are out. Second, each image is capped at 5 MB, and that figure refers to the base64-encoded form. Third, the total request size allowed is lower. Check the encoded size of each image before sending, and watch the overall payload when one request carries several images.